**Cleaning up a stray connection in the MCP Inspector without a restart**

When a server has crashed, or a connection has stayed open after its browser tab went away, restarting the MCP Inspector is unnecessary. The web client has a view of all sessions, meaning the connections its backend holds, whichever tab opened them. For each one it reports server, session ID, transport, status, time of creation, the last time a tab was attached and the count of queued events. The header button immediately to the left of Client settings opens this view, named Active Sessions.